Transcripts, recordings, summaries, CRM (customer relationship management) and account context are the inputs that the Endgame plugin for Claude uses when it looks back over a call. The call can be with a customer, a prospect or a partner, or it can be a renewal, implementation, support or sales call. Within the plugin, this job belongs to the skill called call-review.